`modernize-verify`, the proof command of the Code Modernization plugin for Claude Code, runs old and new code on the same inputs wherever the legacy code can run, and a script compares every byte. Only fields that must vary, such as timestamps and generated ids, are masked, and every masked field is listed in the result. Floating-point output can be compared within a declared tolerance. Any difference a person accepts is recorded with the reason.